**Q: There seem to be three ways to handle certs for a Claude Enterprise MCP tunnel. How do I pick?**

The tunnel's proxy needs a server certificate from a certificate authority (CA) that the tunnel trusts. Go down this list in order and stop at the first match:

1. **Your own server certificate.** Pick it when the CA key has to stay outside the deployment. You create a dedicated CA, and issuing and renewing the certificate is your job.
2. **Your own CA.** Pick it when the deployment can't hold a setup token or can't reach `api.anthropic.com`. You create the CA, and its key lives in the deployment.
3. **Setup token.** This Owner-created token covers the remaining cases. The CA key is in the deployment here too.

Only the first option keeps the CA key out.